In Claude for Manufacturing, the supplier-quote-request skill keeps unpriced quantity breaks on the bid record. A quantity break is an order quantity at which the quote package asks for a price. When the package asked for a break and the supplier did not price it, Claude does not drop that break; it stays on the record with null values. The skill's reason is that this is "the gap a buyer most needs to see."